A transcription service registers its podcast-studio customers with Anthropic whenever a server instance starts. After a week of deployments, one studio has dozens of different IDs. The developer is puzzled, because every call passed the same internal customer number.

The cause is that `POST /v1/user_profiles` on the Claude API isn't idempotent. Each call makes a new user profile, the record that attributes traffic to one end customer. Passing a `reference_id`, your own ID for the customer, that matches an existing profile doesn't prevent the duplicate.

The fix is to create one user profile per studio before the first request that carries its ID, and onboarding is a common place for that. The service saves the returned `id` on the studio's customer record. All instances read it from there and reuse it, and none creates its own.